**Path-scoped rules and shell edits in Claude Code**

Path-scoped rules, the `.claude/rules/` files that use a `paths` frontmatter field to target certain files, have a gap: Claude Code doesn't load one when Claude changes a matching file with a shell command such as `sed -i`. The rule's instructions are therefore not triggered by that kind of change. If Claude needs the instructions for shell edits too, place them in a rule that loads when a session starts. Rules without `paths` frontmatter are loaded at launch.